A lawyer who has finished a Westlaw Deep Research run in Claude may want the report again later, or may have a further question that builds on it. Neither need requires starting over. Returning to the completed conversation retrieves the report, and follow-up questions can be asked in that same conversation without restarting research. Both features are part of the CoCounsel Legal plugin for Claude.